**Q: My draft slide says the target has "a lot of growth", has "pretty good margins" and is "getting bigger". How would the pitch-agent plugin's terminology guide have me reword those?**

The IB Terminology Reference, a wording guide for investment banking (IB) materials in the ib-check-deck skill of the pitch-agent plugin (GitHub repository anthropics/financial-services), covers all three. "A lot of growth" becomes "significant growth" or "X% growth". "Pretty good margins" becomes "attractive margins" or "margins of X%". "Getting bigger" becomes "pursuing growth" or "expanding operations". For the first two phrases, one option is a more formal adjective and the other is an actual percentage, with X standing for the figure.